The delete call for Claude Tag Bundle credentials has no undo. A Bundle is where Claude Tag holds the credentials that Claude uses with outside services from Slack, and the Claude Tag API (beta, Claude Enterprise organizations only) never returns a credential's secret in any response. To add a deleted credential again, you must supply the secret from a copy that you hold yourself. Check that such a copy exists before you send the request if the credential might be needed later.